**How to keep an unattended Claude Code session retrying through capacity errors**

An unattended session has nobody to restart it when the API returns `429` or `529` capacity errors. Claude Code's retry watchdog handles that case, and two companion variables tune it.

1. **Turn the watchdog on.** Set `CLAUDE_CODE_RETRY_WATCHDOG=1` (Claude Code v2.1.186 or later). Claude Code then goes on retrying `429` and `529` errors beyond `CLAUDE_CODE_MAX_RETRIES`. Spend limits and exhausted usage credits can still end the retries.

2. **Bound the wait if you need to.** By default the wait has no limit. `CLAUDE_CODE_RETRY_WATCHDOG_MAX_WAIT_MS` (v2.1.295 or later) sets how many milliseconds each API request may spend waiting out those errors. After that time is used up, the next such error ends the request. Write a positive whole number in plain digits.

3. **On a claude.ai subscription, consider rechecking usage limits.** While a request waits for a usage limit to reset, `CLAUDE_CODE_RETRY_WATCHDOG_USAGE_LIMIT_RECHECK_MS` (v2.1.305 or later) sets the shortest gap between checks of whether the limit has already been lifted. A check that finds it lifted sends the request immediately. The value is a whole number in plain digits from `60000` (one minute) to `10800000` (three hours).

```bash
export CLAUDE_CODE_RETRY_WATCHDOG=1
export CLAUDE_CODE_RETRY_WATCHDOG_MAX_WAIT_MS=1800000          # 30 minutes
export CLAUDE_CODE_RETRY_WATCHDOG_USAGE_LIMIT_RECHECK_MS=60000 # 1 minute
claude
```

Both companion variables depend on the watchdog being set. The rechecks have further conditions. They cover only a claude.ai subscription's session or weekly limit, and only while usage credits aren't in use. None are made while `CLAUDE_CODE_DISABLE_NONESSENTIAL_TRAFFIC` is set, or when the recheck variable is unset or outside its range.